`hostPattern` entries in Claude Code's managed `strictKnownMarketplaces` allowlist test a regex against a plugin marketplace's host, and that host depends on the source type. For `github` sources it is `github.com`. For `url` sources, and for `git` URLs with a scheme such as `https://` or `ssh://`, it is the hostname in the URL. For a scheme-less SSH address in `user@host:path` form, such as `git@git.example.com:tools/plugins.git`, it is the part between `@` and `:`. Other scheme-less `git` forms have no host. `file` and `directory` sources have none either and never match.